A logistics firm buys its AI services through Microsoft, while its small research group holds a direct Claude API account. The firm wants one model for a route-planning code agent in both places, and the researchers are also curious about a speedier option for interactive sessions.

Claude Opus 5.5 (`claude-opus-5-5`) covers both teams. At its launch on September 22, 2026, it was available in five places:

- the Claude API
- Claude in Amazon Bedrock
- Claude Platform on AWS
- Claude Models on Google Cloud (Google managed)
- Claude in Microsoft Foundry

The production team can reach it through Claude in Microsoft Foundry, and the researchers through the Claude API. Fast mode became available for Claude Opus 5.5 that same day, as a research preview, and the announcement named the Claude API for it. The research group's direct account is therefore the place to try fast mode.